# Supporting files and privacy rules in the guideline-generation skill

The guideline-generation skill belongs to Brand Voice, a Claude Cowork plugin by Tribe AI published in Anthropic's knowledge-work-plugins repository on GitHub. It turns brand documents, conversation transcripts, discovery reports and user input into structured brand voice guidelines. Two reference files shape that output, one file stores it, and a set of privacy constraints governs the work along the way.

The first reference file, `references/guideline-template.md`, is the complete output template. It lists all sections of a guideline document, defines the fields and gives formatting guidance. The second, `references/confidence-scoring.md`, contains the methodology for confidence scoring along with its thresholds and examples. A confidence score rates each part of the guidelines as high, medium or low according to the evidence behind it.

The finished document has a default home. In step 8 of the workflow, titled "Save for Future Sessions", the skill directs Claude to store it as `.claude/brand-voice-guidelines.md` within the user's working folder.

Privacy is not treated as a final filter applied just before that save. The skill tells Claude to enforce its constraints "throughout the entire generation workflow, not only at output time". There are three of them. Customer names and contact information are to be redacted from all examples. Company names in transcript excerpts are to be anonymized when this is requested, which makes it the one conditional rule. Any sensitive information detected during processing is to be flagged.